**Stuck on domain proof for Linked billing: a message where the DNS record should be. Can I skip past it and finish later?**

No, you can't continue until the issue that the message describes is resolved. When you publish or change a Linked billing app (Claude Platform OAuth, in beta), the **Prove your domain** dialog box normally gives you a TXT record to add to your DNS. Sometimes it displays a message in place of that record. One example is a notice that your organization already has 20 domain names. This differs from a domain that reads **Not proven** after you add a record, where the DNS change just needs time to take effect. For help with the message, contact [Anthropic support](https://support.claude.com/en/articles/9015913-how-to-get-support).